# Code review: an organization admin tool on the Anthropic Rust SDK

A pull request adds a tool built on the beta organization methods of the Anthropic Rust SDK (anthropic-sdk-rust), together with a fake HTTP server for tests. The relevant lines:

```rust
// Fake server routes
// PATCH /v1/organizations/api_keys/{api_key_id}
// PUT   /v1/organizations/federation_rules/{federation_rule_id}
// GET   /v1/organizations/external_keys/{external_key_id}/validate
// TODO: create API keys, delete federation rules

client.beta().organization().api_keys().update(key_params).await
client.beta().organization().federation().rules().update(rule_params).await
client.beta().organization().external_keys().validate(validate_params).await
```

**The PATCH and PUT routes will never match.** The SDK's `update` methods for API keys, external keys, federation issuers and federation rules each send a POST to the resource's own path. Register `POST /v1/organizations/api_keys/{api_key_id}` and `POST /v1/organizations/federation_rules/{federation_rule_id}`.

**Validation is a POST too.** `validate(ExternalKeyValidateParams)` calls `POST /v1/organizations/external_keys/{external_key_id}/validate`, and its result type is `ExternalKeyValidateResponse`.

**Drop "create API keys" from the TODO.** `api_keys()` has three methods and none creates or deletes a key. `retrieve(ApiKeyRetrieveParams)` is `GET /v1/organizations/api_keys/{api_key_id}`, `update(ApiKeyUpdateParams)` is the POST above, and both return `BetaApiKey`. `list(ApiKeyListParams)` is `GET /v1/organizations/api_keys` and returns `Page<BetaApiKey>`.

**Federation rules have `archive` and no delete method.** `archive(RuleArchiveParams)` sends `POST /v1/organizations/federation_rules/{federation_rule_id}/archive`. To cover the whole `rules()` accessor, the fake server also needs POST and GET on `/v1/organizations/federation_rules` for `create(RuleCreateParams)` and `list(RuleListParams)`, and GET on the `{federation_rule_id}` path for `retrieve(RuleRetrieveParams)`. `list` resolves to `Page<BetaFederationRule>`. Create, retrieve, `update(RuleUpdateParams)` and archive resolve to `BetaFederationRule`.